For the fourth time this morning, Claude Code has blocked a write to the same team cloud bucket. Omar, who trains forecasting models, keeps approving each attempt by hand and suspects there is a better way.

Repeated denials for one destination usually mean that the auto mode classifier is missing context. Auto mode sends tool calls through that classifier in place of routine prompts, and by default it trusts only the working directory and the current repo's configured remotes. Approving an action on the **Recently blocked** tab adds no permission rule, so a retry can be blocked again.

Omar has two ways to supply the context. He can add the bucket to `autoMode.environment` himself, or run `/auto-mode-setup` to have Claude Code draft the entries. Either way, he finishes by running `claude auto-mode config` to confirm the change took effect.